**Granting, changing and revoking access to a Google Drive file**

Sharing a file means creating a permission that names a `type`, a `role`, and either an `emailAddress` or a `domain`. Options on that call include `sendNotificationEmail`, `emailMessage`, `transferOwnership`, `moveToNewOwnersRoot` and `supportsAllDrives`; the request is `POST /files/{fileId}/permissions`. To alter someone's role later, send `PATCH` with `{role}`; to withdraw access, send `DELETE`; to inspect it, send `GET`. An expiry is cleared with the `removeExpiration` param. Those three methods target `/files/{fileId}/permissions/{permissionId}` in the Google Drive API v3, as the google-drive-api skill in Anthropic's claude-tag-plugins describes.